Building a new user interface, or reshaping one that already exists, without ending up with choices that read as templated defaults is the purpose of a skill in the anthropics/claude-plugins-official repository on GitHub. It offers guidance for distinctive, intentional visual design and helps with aesthetic direction and typography. The skill is called frontend-design, and its instructions live in the file `plugins/frontend-design/skills/frontend-design/SKILL.md`.